The Anthropic organization behind a Claude Platform on AWS setup is always a new one, created when you sign up. An Anthropic organization that you already have can't be converted for use with the platform. Amazon Bedrock works differently: its two Claude integrations, `bedrock-mantle` and `bedrock-runtime`, require no Anthropic organization at all.